Two different identifiers can refer to a Slack channel: Slack's own `channel_id`, and the `id` of the channel object, which begins with `slch_`. When the Anthropic Terraform provider (public beta) reports which Slack channel a Bundle is attached to, it gives the second of these and not Slack's value. In the results of the `anthropic_beta_claude_tag_bundle_targets` data source, that `slch_` String appears in the item attribute `slack_channel_id`.

```hcl
data "anthropic_beta_claude_tag_bundle_targets" "by_channel" {
  bundle_id = "capp_..."
}

output "slch_ids" {
  value = data.anthropic_beta_claude_tag_bundle_targets.by_channel.items[*].slack_channel_id
}
```